An office assistant gives Claude two custom tools: one searches an internal wiki, and the other switches off meeting-room lights and returns nothing. The developer has been flattening everything into strings and sending the filler word "done" for the lights.

A `tool_result` block, which returns a tool's output on the Claude API, is more flexible than that. Its `content` accepts either a plain string or a list of content blocks, and four block types are allowed in that list: `text`, `image`, `document` and `search_result`. The wiki tool can therefore return structured blocks. Because `content` is optional, the lights tool can send an empty result carrying only `type` and the `tool_use_id` of the call it answers:

```json
{
  "role": "user",
  "content": [
    {"type": "tool_result", "tool_use_id": "toolu_01A09q90qw90lq917835lq9"}
  ]
}
```